Subagents, workflows, and the background or helper requests Claude Code makes for itself, with compaction and session titles as examples, all run outside the main conversation and have their own prompt cache lifetime control. To hold their cache for five minutes or for one hour, write `"5m"` or `"1h"` under the key `subagentPromptCacheTtl`. User, Project, Local, and Managed settings files all accept it, starting with Claude Code v2.1.242.

```json
{
  "subagentPromptCacheTtl": "5m"
}
```